**I saw a Homebrew install command for `ant`. Is it Mac-only? Half my team is on Windows.**

It isn't limited to the Mac. `ant`, the official CLI for the Claude Platform, runs on macOS, Linux or Windows. Homebrew is one way to install it:

```sh
brew install anthropics/tap/ant
```

Go is the other, and it needs Go version 1.22 or later:

```sh
go install 'github.com/anthropics/anthropic-cli/v2/cmd/ant@latest'
```

The Go install places the binary in your Go bin directory, by default `$HOME/go/bin`, or `$GOPATH/bin` if `GOPATH` is set. Add that directory to your PATH if the command isn't found afterward.